**If I embed my web dashboard in an MCP App, will users already be logged in through Claude? Anything else to plan for?**

Don't count on that. Claude passes no session to an embedded site, which is a website your MCP App loads in an `<iframe>` inside its view. Work out how users will sign in to your dashboard before you start building.

Device features are the second thing to check up front. A connector's views (the rendered instances of your app's UI in Claude) can lose device features such as the camera, so find out which ones your connector's views lose before you depend on them. Also confirm where your site can load at all, since Claude treats directory connectors and custom connectors differently.